**Deleting a Claude Code cloud session**

Delete is the action that removes a Claude Code cloud session, meaning a session that runs on cloud infrastructure, from claude.ai/code. Once the deletion goes through, the session disappears and there is no way to reverse it. Claude Code asks for your confirmation before it deletes the session, so choosing Delete does not remove anything until you confirm.